A warehouse scheduling assistant produces long stretches of reasoning, and its developer wants that reasoning cached for follow-up questions. Her first idea is to put a cache marker directly on the reasoning when she sends it back.

The Claude API doesn't allow this, because a thinking block, which holds Claude's reasoning, can't have `cache_control`. The block is cached as part of the content before a later cache breakpoint. She should set the breakpoint on content that comes after it, such as the next user message:

```text
User:      [text]
Assistant: [thinking] [text]
User:      [text, cache breakpoint]
```

On a model that keeps earlier thinking, such as Claude Opus 5.5, the block is included in what that breakpoint caches. Cached thinking blocks count as input tokens when they are read, even though she doesn't see them again, so her usage estimates need to include them.